A music festival's stage-scheduling agent runs on Claude Fable 5.2, and now and then a turn is retried on one of that model's permitted fallback targets. The developer assumed a retry was an exact second attempt, with everything worked out so far still in view.

The Claude API treats such a retry as a turn on another model. Claude Fable 5.2 records its reasoning in thinking blocks, and most models can't read them. The API therefore drops that reasoning for the retried turn unless the model handling it can read the blocks. Apart from Claude Fable 5.2 and Claude Mythos 5.2, only Claude Opus 5.6 can.

The retried request still succeeds, and the dropped blocks aren't billed. The developer should keep sending the whole conversation. To see which retries lost reasoning, send the `thinking-binding-controls-2026-08-01` beta header and read the `input_transformations` array, which lists each dropped block.